A spreadsheet add-on written in Python has Claude Opus 5.6 build a tricky lookup formula, then asks for a short cell comment. The comment should cost less work than the formula.

Per-message effort (beta) handles the drop. In the Python SDK the call goes through `client.beta.messages.create`, with the beta named in `betas`. The top-level `output_config` stays at `high`, and the change is one entry in `messages`:

```python
client = anthropic.Anthropic()

response = client.beta.messages.create(
    model="claude-opus-5-6",
    max_tokens=4096,
    output_config={"effort": "high"},
    messages=[
        {"role": "user", "content": "Write a formula that sums B2:B50 where column A says Paid."},
        {"role": "assistant", "content": '=SUMIF(A2:A50,"Paid",B2:B50)'},
        {"role": "system", "content": [], "output_config": {"effort": "low"}},
        {"role": "user", "content": "Write a short cell comment for it."},
    ],
    betas=["mid-conversation-output-config-2026-07-01"],
)
```

The empty system message follows an assistant turn, so `low` applies from the final user turn. Earlier messages are unchanged, which keeps the cached prefix matching.